**`ant auth login --profile flagged-messages`**

This CLI command signs you in on your own computer and gets a token for reading a Safety Case's flagged messages on Claude Platform, through the Safety Cases API (beta, part of the Compliance API):

```bash
ant auth login --profile flagged-messages --scope flagged_messages:read
```

It requires the admin role in your Claude Console organization. Signing in makes `flagged-messages` the active profile for every client on the machine. That profile's token does nothing except read flagged messages, so any other request that uses it fails.